A help desk analyst is testing Claude in Slack before a company-wide rollout and hits three different errors in one afternoon. He starts drafting an escalation for each.

All three Claude Tag errors call for another attempt first:

- "Couldn't load Slack scopes. Reload the page to try again." appears when the **Slack** page, or a workspace or channel page, fails to load. Reload the page.
- "Couldn't check this channel just now" comes back in place of a reply in the test channel. Mention `@Claude` again.
- "Something went wrong starting a session" also replaces a reply in the test channel. Retry first, and look further into session-start problems if it persists.

He reloads the page and repeats both mentions, keeping his escalation draft for the session error in case it continues.